The Job Post Structure Guide is a reference file inside the job-post-builder skill, one of the skills in Anthropic's Small Business plugin, published in the GitHub repository anthropics/knowledge-work-plugins. Its path is `small-business/skills/job-post-builder/reference/job-post-structure.md`. The file tells Claude to use its structure for every job post. Its stated goal is "a posting that attracts strong, self-aware candidates — not one that checks an HR box."